**Q: What do I feed OpenArt's agents, and what comes back?**

According to OpenArt's listing on the Claude Marketplace, you supply two things: a brief describing what you want, and the assets you already have. OpenArt's agents, which are powered by Claude, turn those inputs into finished video, images and audio. The output is therefore broader than video, even though OpenArt is labeled an AI video agent. The listing also says that leading creative models are available in one place on the platform.